**Using a short model alias in a Claude Code hook**

Writing `sonnet` or `haiku` is a brief way to refer to a model, and such short names are called model aliases. One place in Claude Code that began taking them on November 20, 2026, with version 2.1.330, is the prompt hook. The alias goes in the hook's `model` field, as in this fragment:

```json
"model": "sonnet"
```